**`403` from the egress gateway**

A `403` error is how the egress gateway of self-hosted Claude Managed Agents refuses a sandbox's request to a host that isn't on your list. The gateway, `cma-egress`, is a proxy between sandboxes and the internet, and while it is on, sandboxes have no other route out. The list is the server's `egress.allowed_hostnames` setting, which takes exact public hostnames with no wildcards. It should include every host that agents' commands download from.